# Who Sees Your Work in Claude Data, and Whose Connection Supplies the Numbers

Claude Data builds dashboards, data stories, narrated short videos and letters from questions about a company's data. It is available on Pro, Max, Ultra, Team and Enterprise plans. Sharing in Claude Data involves two separate questions: who can open the item, and whose access to the data source is used to fill it.

**Who can open it.** Anything you create in Claude Data is private to you at first. Other people get it only when you open the item and click "Share." The audience is not confined to colleagues, because Claude Data work can also be shared with people outside your organization.

**Whose access supplies the data.** Behind each chart is a query that Claude wrote and runs against a connected source, such as a data warehouse. When a dashboard is shared in the ordinary way, without live sharing, the data loads through the connections of whoever is viewing it. If Maria shares a revenue dashboard with Tom, Tom's connections load the data when Tom opens it.

Live sharing, a beta feature, changes whose connection is used. With it turned on, people in Maria's organization see results that come from Maria's connections, and that includes saved results. The feature runs on her access to the data source, so everyone she shares the dashboard with sees those results, including people who have no access to that source themselves. Before she shares a dashboard this way, she should review what it displays.

| Sharing mode | Data comes from |
|---|---|
| Without live sharing | Each viewer's own connections |
| With live sharing (beta) | The sharer's connections, including saved results |